**Claude Fable 5.2 hands off more work than I'd like. Where do I look first, the subagent tool description or somewhere else?**

Start with your system prompt, skills and agent files. If any of them tell the model to delegate, review those lines before touching the tool.

Changing the description is warranted only when Claude Fable 5.2 starts more subagents than the tasks need. It helps most in a harness that already invites delegation and where subagents take a large share of your tokens. With a plain description and nothing else asking for delegation, you likely need no change. If you do edit `tools` or `system`, do it in new conversations, since resuming a stored one afterward can fail the prefix check with a 400 error.